An operations director who owns her company's Claude Team plan hears a complaint: a new hire says Claude recalled his context on his personal account but recalls nothing from chat to chat at work. The explanation may lie in how Claude's memory, which carries context from chats into new conversations, starts out in organizations.

On Team and Enterprise plans, owners control whether memory is available. The starting state then depends on the organization's age. In most organizations created on or after October 31, 2026 (Pacific Time), memory starts on for each member unless they turned it off before with the same account; some exceptions exist. In older organizations, it is off for each member until they turn it on. If hers is older and memory is available, the new hire enables it himself.